Low, Medium, High and Max are effort levels in the Claude app, where effort sets how much thinking Claude applies to a response. Low and Medium work well for routine tasks and stretch your usage further. High offers the best overall balance of quality and speed. Max is the most thorough option, and it is best suited to tasks that call for the deepest possible reasoning and the most thorough analysis.